**Returning users without a password**

Someone adds a remote MCP connector in Claude, picks **Continue with Claude**, and gets a new account with the connector's product. No password with that product was ever created. On a later visit, a login page showing only a password form would give this person nothing to use. That gap explains a rule of the beta option for signing in with Claude, which is open to connectors with a Verified listing: the authorization server's login page must include a Claude button.